If one tool execution must not interfere with another on your own infrastructure, you have to build that separation, because Claude Managed Agents (beta) does not supply it for self-hosted sandboxes. The reason is where responsibility divides: the sandbox marks the end of Anthropic's security boundary, and everything about isolating executions within it falls to the host. Related duties on your side include applying least privilege to the process user and mounting only the directories that the tools require.